Kenji, a solo developer on the Claude Max plan, wants Claude to work with his GitHub repositories. A forum post told him he'd need to create an app in GitHub first, and he is putting it off.

Whether he needs one depends on which URL of GitHub's remote MCP (Model Context Protocol) server he enters in Claude's **Add custom connector** dialog. With the base URL, he registers no OAuth client:

```
https://api.githubcopilot.com/mcp/
```

He signs in to GitHub through a client that Anthropic has already registered with GitHub.

The forum advice applies to toolset and read-only URLs, such as `https://api.githubcopilot.com/mcp/x/issues` or a GitHub MCP server URL ending in `/readonly`. Those need a GitHub App he registers himself, entered with both its client ID and its client secret.